An architect sees a Python lookup table that maps types to handler functions and thinks a plain branch statement would be tidier in TypeScript.

The run1-toml difference report in Anthropic's code-migration-kit-with-claude-code repository judged that trade for toml 0.10.2's `dump_funcs` table, calling it a load-bearing extension point. Translation A (rulebook) kept it as a `Map<string|Function, DumpFunc>` keyed by `_py_type` tags and constructors, which subclasses mutate as in Python. Translation B (scratch) restructured it into a `switch` in `dumpValue`. As a result `TomlNumpyEncoder` was dropped entirely, and `TomlPreserveCommentEncoder` relied on a duck-typed `isCommentValue` that misclassifies any leaf object with a `dump` function as a comment.

The verdict was "rulebook right". Because the rulebook had no mapping for type-keyed dicts, A had invented one, and the report said to canonize it as Amendment 5.